Choir rehearsals over video go badly when a singer's laptop uses the wrong microphone or a barking dog drowns out the altos. Joseph volunteers as the choir's programmer and wants device pickers and mute buttons in the group's Windows app.

Sound in the Zoom Video SDK for Windows belongs to `IZoomVideoSDKAudioHelper`. The Windows API reference in the Zoom plugin for Claude lists three groups of methods. `startAudio()` connects to audio and `stopAudio()` disconnects. `muteAudio(user)` and `unmuteAudio(user)` mute or unmute a user. For hardware, `getMicList()` and `getSpeakerList()` list the available devices, while `selectMic(deviceId, name)` and `selectSpeaker(deviceId, name)` pick one.

```cpp
IZoomVideoSDKAudioHelper* audio = sdk->getAudioHelper();
audio->startAudio();
audio->selectMic(deviceId, name);
audio->muteAudio(user);
audio->unmuteAudio(user);
audio->stopAudio();
```

Joseph fills his two dropdown menus from the list methods and calls the matching select method when a singer makes a choice.